What can an application send to a Claude Managed Agents (beta) session? To give the agent a goal, it sends `user.define_outcome`, and for text, images or documents it sends `user.message`. Stopping the agent mid-run takes `user.interrupt`. Tool handling uses `user.tool_confirmation` (approve or deny), `user.custom_tool_result` (reply to a custom tool call) and, in `self_hosted` environments only, `user.tool_result`. A 400 error comes back if any user event contains the placeholder block `{"type": "redacted"}`.